Priya, a developer at a logistics firm, sent one request to prepare a new dispatch channel for Claude and configure it in the same breath. The response was an error about her configuration, and she needs to know whether anything was created.

With the Claude Tag Set Up Slack Channel endpoint (`POST /v1/organizations/claude_tag/slack_channels`, beta), the work happens in two steps. The channel is set up first; then `settings`, if sent, is applied the same way an update applies it. If that second step is refused, the response she receives is the refusal, but the first step stands: the channel remains set up with every setting unset. The error's `details.slack_channel_id` field holds the channel's identifier. Priya can take that identifier, correct the refused value, and send the settings through the Update Slack Channel endpoint, `POST /v1/organizations/claude_tag/slack_channels/{id}`.